The Python helper `backup_file` copies a file before the Claude API's text editor tool (`str_replace_based_edit_tool`) changes it. Using the `uuid`, `os` and `shutil` modules, it builds a name from `uuid.uuid4()` and the file's base name, then returns the result of `shutil.copy` if the file exists and `None` otherwise. Keep `backup_dir` outside the directories Claude can edit.

```python
def backup_file(file_path, backup_dir):
    """Create a backup of a file before editing."""
    # Keep backup_dir outside the directories that Claude can edit
    backup_name = f"{uuid.uuid4()}-{os.path.basename(file_path)}"
    if os.path.exists(file_path):
        return shutil.copy(file_path, os.path.join(backup_dir, backup_name))
    return None
```